**My MCP client treats every non-error reply to `resources/read` as file contents. Can a successful response be anything else?**

Yes, so that assumption needs fixing. In the Model Context Protocol (MCP) 2026-07-28 schema, a successful server response to `resources/read` has the type `ReadResourceResultResponse`, and its `result` is a union of two types:

```ts
interface ReadResourceResultResponse {
  jsonrpc: "2.0";
  id: RequestId;
  result: InputRequiredResult | ReadResourceResult;
}
```

A `ReadResourceResult` is the case you already handle: it has the `contents` array with the resource data. The `result` can instead be an `InputRequiredResult`, which still arrives in a successful response and not in an error. Have your client determine which of the two it received before it looks for `contents`.